**Tools that call `api.anthropic.com` or a gateway host in Claude Desktop**

If tools call `api.anthropic.com`, the inference provider's host, the gateway's host or the OTLP collector's host, those hosts needed an explicit entry starting with Claude Desktop v2.37337.1. That release, dated 2026-10-13, ended the practice of adding them automatically. The place to list them is the managed configuration key `coworkEgressAllowedHosts`.